Session titles load in the left pane and the right pane shows an error. That is the bug report for a transcript browser at a satellite imaging company, whose Claude Enterprise organization uses customer-managed encryption keys. The developer's first guess is a broken credential, yet the list of sessions keeps arriving.

The pattern points to the encryption key. Organizations with customer-managed encryption keys normally receive local session transcripts (sessions on users' machines) from the Claude Compliance API as usual. While the key cannot be used, the behavior splits: session metadata is still listed, but the messages endpoint returns 503 Service Unavailable instead of transcript content.

The developer asks whoever manages the key to check that it is usable. The browser also gets a change: on a 503 from the messages endpoint, it labels the transcript unavailable and does not record the session as empty.